One sandbox per session is the layout that the getting-started stack and the Kubernetes deployment stack use for self-hosted Claude Managed Agents, and both also keep a particular credential outside those sandboxes. The reason is that agent-run code can call the server with any credential it finds in its sandbox. With this credential, the code could read events from, and post tool results to, all sessions in the environment. The credential is the environment key.